An NVIDIA OpenShell sandbox can come up with no file restrictions in force if the host's Linux kernel cannot enforce them, because the default setting, `best_effort`, starts the sandbox anyway. To make the sandbox refuse to start in that situation, a policy uses `hard_requirement` instead. Both values belong to the `landlock` part of the policy, named for the kernel feature that enforces the sandbox's filesystem paths, as the README of the claude-quickstarts OpenShell demo for Claude Managed Agents explains.